To look up one webhook endpoint that belongs to an organization, when its ID is already known, send a GET request to `/v1/organizations/webhooks/{webhook_endpoint_id}` on the Claude API and include `anthropic-beta: webhooks-2026-10-07` among the headers, because this API is in beta. The name of this operation is Get Organization Webhook Endpoint. It works once Anthropic has turned organization webhook endpoints on for the organization, and organizations that have HIPAA readiness enabled cannot use it.